`generated_files` is an array on a chat message in the Claude Compliance API, and its IDs come in two forms, `claude_gen_file_...` and `claude_file_...`. Both are accepted by the generated-file endpoints, `/v1/compliance/apps/chats/generated-files/*`, which is where every ID from the array should go for content or metadata. An ID in a form those endpoints do not accept, such as a chat ID, returns a 400 `invalid_request_error`:

```text
Invalid claude_gen_file_id format: 'claude_chat_01H5CWunD7RpVJ5bHa8RCkja'
```